**Which Claude API traffic actually produces Access Transparency records? I assumed the hostname decides it.**

The hostname alone doesn't settle it, since coverage at `api.anthropic.com` is split. Access Transparency covers Claude API prompts, completions, and data directly embedded in the API inputs. When a person at Anthropic views that content, an `anthropic_access` event is written to your Compliance API Activity Feed.

The Message Batches API and the Files API sit on the same host but are not covered. This matches zero data retention (ZDR), which doesn't cover those two APIs either. If your application mixes direct Messages API calls with batches or file uploads, the feed won't report human access for the batch and file portions.